With a conference talk two days away, a glaciologist needs a figure on his laptop to paste into his slides. He made it in the standalone Claude Science app and has since added that project to Claude, so he can see the project but doesn't know how to get the image out.

Files in an added project can be downloaded from Claude directly. He opens the project on claude.ai or in the Claude desktop app and selects **Files** or **Context**, whichever of the two he sees. He then opens the file and selects the **Download** icon.

Some file types, like `.exe` and `.js`, can't be downloaded. If the project contains a file of such a type, he can't download it from Claude this way.